**Time-sensitive wording: a bad version and a better one**

Time-sensitive wording ties an instruction to the calendar, and Agent Skills on Claude Platform should leave it out because it will become wrong. This is the kind to avoid:

```markdown
If you're doing this before August 2025, use the old API.
After August 2025, use the new API.
```

The better layout opens with the current method alone:

```markdown
## Current method

Use the v2 API endpoint: `api.example.com/v2/messages`
```

Anything about the earlier API moves to a separate "Old patterns" part further down.